When Claude Desktop on third-party (3P) moves work to another model on its own, which it can do from version 20.10192.0 without asking the user, the region or route parts of the model ID usually steer the choice. An overloaded `eu.anthropic.` model, for example, hands work only to other `eu.anthropic.` models. One kind of ID is free of that matching, whether the cause is an overload or the model's removal from the administrator's `inferenceModels` list. Work on a `global.anthropic.` model may land on any ID that the list contains.